**I think I found a security hole related to Claude Science. Should I post it somewhere, or is there an official channel?**

There is an official channel. Anthropic manages its security program through HackerOne, and you report vulnerabilities using its HackerOne submission form:

`https://hackerone.com/4f1f16ba-10d3-4d09-9ecc-c721aad90f24/embedded_submissions/new`

This is the reporting route listed for the Claude Science desktop app, which has closed now that Claude Science is in Claude. The Anthropic Trust Center (trust.anthropic.com) and the Transparency Hub (anthropic.com/transparency) provide trust and safety information, while the HackerOne form is where a vulnerability report goes.